# How to fetch one flagged message with the Compliance API

When Anthropic flags a message for your organization to review, the Get Review Item endpoint of the Compliance API, in the beta part of the Claude API, returns that message with its request and its response. The call is `GET /v1/compliance/review/items/{item_id}`.

**Step 1. Find the ID.** The `item_id` path parameter identifies the item. For a message, use the ID that the client received when it made the call, or the ID that a review case lists. It looks like `msg_...`.

**Step 2. Check your credential.** In a Claude Console organization, authenticate with an OAuth token that carries the `flagged_messages:read` scope. The scope is not enough by itself, because the user or service account behind the token must also have the Admin role.

**Step 3. Decide on the profile header.** A message may have been recorded with a user profile, whose ID starts with `uprof_`. If yours was, pass that ID in `anthropic-user-profile-id`. If the message was recorded with no user profile, omit the header.

**Step 4. Send the request.** For a message recorded without a profile:

```bash
curl https://api.anthropic.com/v1/compliance/review/items/$ITEM_ID \
    -H 'anthropic-version: 2026-10-21' \
    -H "Authorization: Bearer $ANTHROPIC_API_KEY"
```

For a message recorded with a profile, add one line:

```bash
curl https://api.anthropic.com/v1/compliance/review/items/$ITEM_ID \
    -H 'anthropic-version: 2026-10-21' \
    -H "anthropic-user-profile-id: $USER_PROFILE_ID" \
    -H "Authorization: Bearer $ANTHROPIC_API_KEY"
```

The `anthropic-version` header is optional on this endpoint, and so is `anthropic-beta`.